Placement matters for `--max-idle` (the idle timeout) and `--max-concurrent-calls` (the cap on a session's simultaneous tool calls) in the `ant` CLI worker for self-hosted Claude Managed Agents (beta). When `ant beta:worker poll` has an `--on-work` script, which it calls for each claimed work item, it ignores both flags. Put them on the command that the script launches:

```bash
ant beta:worker run --max-idle 120s --max-concurrent-calls 4
```